**`demand-letters/` compared with `matters/` in the litigation-legal plugin**

Anthropic's claude-for-legal repository includes the Litigation Counsel plugin (`litigation-legal`), which stores demand letters and tracked matters in two separate folders.

| | `demand-letters/` | `matters/` |
|---|---|---|
| Purpose | Pre-litigation work product for each demand letter the counsel sends | Matters tracked in the portfolio |
| Immaterial demand | Kept here only, as a work-product record | Not tracked |
| Demand that becomes a matter | Keeps the drafting history | Gets a log row and a `matter.md` file |

The letters on the `demand-letters/` side include preservation demands, employment separation demands, cease-and-desist letters, breach/cure notices and payment demands.

Three reasons for the split appear in the `demand-letters/` README. Routine collections and small-dollar payment demands need no log row, so a demand letter does not always warrant a tracked matter. All demand letters share one workflow shape regardless of whether a matter follows. And a letter that does turn into a matter keeps its drafting history where it is, since the matter's `matter.md` cross-links back to it.

The folders meet at one point. The `demand-draft` command, which drafts the letter, offers afterward to create a matter. When the user says yes, `matters/_log.yaml` receives a row with `source: demand-letter`, and `matters/[matter-slug]/matter.md` links to the letter's folder. An immaterial demand stays out of the portfolio, yet its folder still counts as work product.